A tools programmer at a game studio, Dmitri, already uses Claude Code every day. The artists next to him have Claude Desktop inspecting their Blender scenes, and he wonders whether he has to write his own bridge to get the same access from the client he prefers.

No custom bridge is needed. The Blender connector is built on the Model Context Protocol (MCP), an open standard, and it works with other MCP clients besides Claude Desktop, including Claude Code. An MCP client is the application that connects to an MCP server, here the one started from the BlenderMCP tab under Edit > Preferences > Add-ons in Blender. For setup outside Claude Desktop, Dmitri should consult Blender's MCP server documentation and the Claude Code MCP guide. The browser version, claude.ai, does not work with the connector.